A dashboard for a language-tutoring service shows a link to each freshly cleaned-up set of agent notes. Occasionally it crashes: the cleanup job reports that it is underway, yet the code finds no ID to link to.

The job is a dream, the Claude Managed Agents feature (research preview on the Claude API) that rebuilds a memory store from the existing store and past session transcripts. A dream writes to a separate output memory store, and that store's ID is listed in the dream's `outputs` array, spelled `Outputs` in the C# and Go SDKs. The ID does not arrive the instant the status becomes `running`. It appears shortly afterward, once the workflow has cloned the input store, so a `running` dream can briefly show an empty array. The dashboard should treat that empty array as normal and retrieve the dream again a little later.